**Worked Example: From Website Visitors to a Tagged List with Leadfeeder and Claude**

Leadfeeder's listing in the Claude marketplace pitches its connector as a way to begin with the demand that a company's website already creates, in place of a cold database. The sequence below follows an imagined user through the plain-language requests that the listing describes.

1. **Find.** The user writes, "Which right-fit companies showed interest this week?"
2. **Inspect.** The next message asks what those companies viewed.
3. **Enrich.** The user asks for the right contacts at those companies.
4. **Organize.** The user asks for a list to be built and tagged.
5. **Check.** The last message asks about usage.

Step 4 relates to the connector's seven list and tag tools. For lists there are `create_list`, `add_company_to_lists`, `add_contact_to_lists` and `delete_list`, so the names cover both companies and contacts as list entries. For tags there are `create_tag`, `assign_tags_to_company` and `delete_tag`.

The connector also has retrieval tools, each named for the record it concerns. Company tools are `get_company` and `get_companies_by_ids`. Buyer persona tools are `get_buyer_persona` and `get_buyer_personas`. Campaign tools are `get_campaign`, `get_campaigns` and `get_campaign_stats`. The account tool is `get_account_info`.

In each of the five steps the user's request is an ordinary sentence, since the listing describes finding, viewing, enriching, list building, tagging and usage checks as things to ask for "all in plain language".